**Untrusted directory contents call for isolation**

Files in an untrusted working directory can influence Claude even after that directory's configuration has been shut out, because Claude remains able to read them and to act in the directory. The added protection for this case is an isolation technology, meaning a sandbox, container, or VM that the Agent SDK application runs inside. Use it together with `settingSources: ["user"]` or `settingSources: []`, which skip configuration loading but leave file access in place.